After building a support widget for his company's website, Tomás is asked to bring live help to the Android app, and he assumes the same setup and teardown logic will carry over. According to the Contact Center Android runbook in the Zoom plugin, from Anthropic's knowledge-work-plugins repository, that assumption is the first thing to test. Its opening preflight step is to confirm the channel target and the integration mode for Android.

The reason is that the Zoom Contact Center app path and the web embed path have different lifecycle rules. Tomás therefore settles which channel he is targeting and which path he is on before reusing any logic. If he works with a mobile SDK, the runbook adds two things to verify: the native service lifecycle and the order in which listeners are registered.